**Resource** and **Scope** are two optional fields on an authorization server connection in Claude Tag federated agent access. **Resource** must be an absolute URI without a fragment or spaces, and it can be at most 256 characters long. **Scope** holds scope words separated by spaces, with no quotes or backslashes, and its total length is capped at 256 characters. The limits on both fields describe current behavior and may change.